A team building a meal-planning assistant wants the agent to remember each household's tastes between conversations. They run the agent's tools on their own servers and are hunting for a setting that picks the folder where the remembered notes land.

Claude Managed Agents has no such field. In a self-hosted environment, the SDK worker, `EnvironmentWorker` (Python, TypeScript or Go), claims a work item and downloads every memory store attached to that session. Each store goes under `/mnt/memory/`, at a path derived from its name: a store called "User Preferences" appears at `/mnt/memory/user-preferences/`. Cloud sessions use the same path. The download authenticates with the work item's per-session `secret`.

The team does not have to tell the agent where to look, because the session's system prompt describes the location. Self-hosted memory stores are unavailable on Claude Platform on AWS and Claude Models on Google Cloud (Anthropic managed).